An administrator can't assume that a policy mod, the organization's own Claude Code mod for refusing or auditing other mods, is active in every session. Claude Code can drop all non-built-in mods at once, and the organization's mods get no exemption from that. The trigger is three crashes of the worker thread that runs installed mods. Mods built into Claude Code are outside this unload, while mods installed by users and mods installed by the organization are both covered by it.